**Claude Code in VS Code keeps adding whatever file I have open to my messages. If I turn that off, I suppose it stops sending my highlighted text too?**

No, the two are separate. Claude Code 2.1.271 added a setting called Attach Open File to the VS Code extension. When you turn it off, the open file is no longer added to your messages. Selected text is still attached, though. With Attach Open File off, you can keep a file open without it being added to what you send, and highlight a few lines when you do want Claude to see them.